**Is there a plugin in the Claude marketplace for working with IONOS CLOUD infrastructure?**

Yes. The plugin is called IONOS Cloud MCP, and it is listed in the Claude marketplace. Its stated purpose is to "Inspect and manage IONOS CLOUD infrastructure via MCP." That description covers two kinds of work: looking at the infrastructure you have in IONOS CLOUD, and managing it. MCP, which also appears in the plugin's name, is the means by which that inspection and management happen. The listing page at claude.com/marketplace/plugins/ionoscloud-mcp carries an "Add to Claude" link, which opens in a new tab.